**My agent lost its to-do tools after a model switch**

*I thought the task-tracking tools were always there in Claude Code. I changed the model in my Agent SDK app and they vanished. Bug?*

Probably not. `TodoWrite`, `TaskCreate`, `TaskGet`, `TaskUpdate`, and `TaskList` are on by default only for Claude Opus 4.7, Claude Sonnet 4.6, Claude Haiku 4.5, and earlier models. With any other model you have to opt in before they become available, and the same goes for a model ID that Claude Code doesn't recognize. This default applies in Claude Code v2.1.268 and later, a version the TypeScript Agent SDK bundles starting with v0.3.268. Check which model and which Claude Code version you are running.